A read-only tab in Claude Mobile, no more notifications, and no way to send a message or pair a new phone are the signs that Dispatch, Claude Cowork's retired phone-to-computer beta, has turned off. The feature also vanishes from the web and from Claude Desktop. The mobile tab goes read-only if you have chat history, and it shows old conversations only for now. Save the ones that matter to you.